`claude-fable-5-2` is the model ID for Claude Fable 5.2 on the Claude API, where all customers can use it. The same ID applies on Claude Platform on AWS, on Claude Models on Google Cloud in both the Anthropic managed and Google managed offerings, and on Claude in Microsoft Foundry, where the model runs on Anthropic infrastructure. Amazon Bedrock also offers Claude Fable 5.2, through an inference profile ID such as `global.anthropic.claude-fable-5-2`.